**Is there any way to run my brand's social accounts from inside Claude?**

Yes, the Claude marketplace lists a plugin for this called Windsor.ai for Social Media. Its listing describes it as a way to "Publish and manage organic social from Claude through Windsor.ai." Organic social means unpaid posts and interactions, as opposed to advertising. You work in Claude, and the publishing and management go through Windsor.ai. According to the listing, the plugin covers Instagram, Facebook Pages, LinkedIn company pages, Threads and Google Business Profile, and its tasks include publishing posts, responding to comments and reviews, and reporting on performance.